# Troubleshooting Enterprise Frontier Safeguards Setup and the Data Retention Exemption

These entries cover problems after Anthropic approves a company's Enterprise Frontier Safeguards (EFS) application. EFS is in beta. Applications run through the Verification Portal, Anthropic's site for applying to programs.

**A request to a Covered Model fails with a data retention error**

Covered Models require data retention. The data retention exemption lets an eligible organization that already has Legacy zero data retention (Legacy ZDR) use supported ones under Legacy ZDR. The test is a request to a supported Covered Model, sent from a Legacy ZDR workspace in an internal use organization. Success means that the exemption is in place. The error has two possible readings: the organization lacks the exemption, or the exemption doesn't support that model. Both produce the same failure, so confirm model support before drawing a conclusion.

**The exemption is missing on Claude Platform on AWS or Claude Models on Google Cloud (Anthropic managed)**

An eligible organization on these platforms gets the exemption once it is set to internal use. The portal has no question about organization use there, so the setting comes from Anthropic. Ask your account team or support to set internal use or customer use.

**An organization on Claude Platform can't use EFS**

Check whether it is linked to your company in the portal, since an unlinked organization can't use EFS. If you picked a new organization during setup, the portal usually creates it as you accept the terms.

**The Claude Platform prompts never offer to link an organization that you need**

When the prompts don't explain the omission, contact Anthropic support.